**Comparison: the two resource families of the Anthropic Terraform provider**

The Anthropic Terraform provider, announced in beta on Dec 3, 2026, lets users manage Claude Platform resources as code. Anthropic describes its coverage in two families: organization resources and Claude Managed Agents resources.

| Family | Examples that Anthropic names |
|---|---|
| Organization resources | Workspaces, service accounts, and Workload Identity Federation issuers and rules |
| Claude Managed Agents resources | Agents, environments, vaults, and skills |

**Where they differ.** The families differ in what they hold. A workspace, a service account, a Workload Identity Federation issuer and a Workload Identity Federation rule all belong on the organization side. An agent, an environment, a vault and a skill all belong on the Claude Managed Agents side. Anthropic introduces each list with "such as," so the named items are examples of each family.

**What they share.** One official provider handles both families. It is installed from the Terraform Registry with this source value:

```
source = "anthropics/anthropic"
```

The provider's source code is in a GitHub repository. Anthropic's beta warning applies to the provider as a whole: resource types and arguments can change during the beta. Code written for a workspace and code written for a Managed Agents vault are therefore subject to the same caveat.